Each week, Anthropic's data team reviews a dashboard for its Claude analytics agent next to the pass rate of its offline evals, which are question / answer pairs. Two continuously tracked production measures supply that dashboard: what share of the agent's queries resolve through the governed semantic layer, and what share of responses use correction language ("that's the wrong table," "you're missing the fraud filter"). In "How Anthropic enables self-service data analytics with Claude," published June 2026, the team names this practice passive monitoring.